Mei, a developer at an online furniture store, has never sent a request to a language model, yet her long-term goal is software that carries out multi-step work on its own. She worries that beginner material will stop too early and advanced material will start too late.

"Claude with Amazon Bedrock", a Claude Academy course, spans both ends. It covers using Claude models through the AWS Bedrock API, beginning with basic requests and continuing through advanced agent implementations. Along the way, Mei would learn to make API calls, implement tool use, build RAG (Retrieval Augmented Generation) pipelines, work with MCP (Model Context Protocol) servers, and use Claude Code and computer use for automation. She needs Python proficiency, basic JSON knowledge and an AWS account with Bedrock access to begin.